`BetaSummarizeCompaction`, the object in the Claude API's beta Messages API that compacts a whole conversation into a signed `compaction` block, has no trigger and no pause flag. Sending the parameter is what compacts the conversation. Nothing is sampled after the `compaction` block, which is returned alone.